Safer AI agents were the goal behind a sandboxing tool first developed for Claude Code and then opened up as an early open source preview, with the aim of helping the wider ecosystem build more secure agentic systems. That tool is Anthropic Sandbox Runtime, or `srt`. Its status is beta research preview, and that early stage carries a caveat: both the APIs and the configuration formats may change over time.